**Why a file mentioned by another session is not attached**

When text from another Claude Code session includes an `@` reference to a file or MCP resource, no content comes with it; the reference stays literal. To see the file, the receiving Claude has to open that path on its own machine with its own tools, and that session's permissions decide whether it may. The reason is that cross-session messages are delivered as plain text, mid-turn or at the start of a turn alike. Cross-session messaging starts at Claude Code v2.1.224 on macOS and Linux and v2.1.234 on native Windows.